**The Organization tab of the Claude Console Webhooks page**

The **Organization** tab of the Webhooks page in the Claude Console (platform.claude.com/settings/webhooks) is an alternative to the Admin API for managing organization webhook endpoints, a Claude API beta feature. It covers endpoints for encryption key events and customer-owned storage events, and it requires the `admin` organization role. The tab displays an endpoint's signing secret a single time, when you create the endpoint or replace its secret.